Priya manages Claude Desktop for a hospital supply company's developers. One morning a developer reports that files on the build server changed overnight while his laptop sat untouched, and she wants to know how.

In a Claude Desktop SSH remote session, the Claude Code engine runs on the host. When that engine ends in the middle of a turn (Claude's work until it finishes responding), Claude Desktop can start a fresh engine and tell Claude to continue, even with nobody at the device. The continued turn keeps the session's permission mode, as far as the managed configuration still allows it. In auto mode or bypass permissions mode, Claude can therefore run commands and call tools without asking.

Priya can narrow this in the managed configuration: the `disableBypassPermissionsMode` and `autoModeEnabled` keys limit what Claude can run without asking.